**Binding an upload URL to one write of the declared size**

To limit an upload URL from a Claude connector to a single write of the right length, the server can have the signature cover two headers: `Content-Length` and a write-once condition that its storage really enforces, `If-None-Match: *` being one example. This applies where the signature is able to cover headers, and the values belong in headers, not in the query string. The server lists only the condition in the upload target's `headers`. Without a `form` field, Claude supplies `Content-Length` itself from the file's `size`. The rule is part of the experimental MCP File Uploads and Downloads extension.